The `anthropics/financial-services` repository (Claude for Financial Services) keeps its plugins under `plugins/`, which has three subdirectories. `agent-plugins/` holds one self-contained plugin per named agent, `vertical-plugins/` holds skill and command bundles by vertical plus MCP (Model Context Protocol) connectors, and `partner-built/` holds partner-authored plugins from LSEG and S&P Global. At the top level, `claude-for-msft-365-install/` contains admin tooling to provision the Claude Microsoft 365 add-in. `scripts/` contains `deploy-managed-agent.sh`, `check.py`, `validate.py`, `orchestrate.py` and `sync-agent-skills.py`.